Claude Fable 5.1 handles very long tasks without needing much instruction on methodology, and this is especially true when the goal is stated clearly. One kind of guidance does pay off on complex asynchronous workloads: a nudge telling the model not to end its turn while work is still outstanding. A prompt for such a job can therefore be light on procedure and explicit about the goal and about continuing until the work is done.